**I did the first Claude security workshop, where we worked on a single bug. What does Level 2 add?**

Anthropic's "Claude for Security Leaders, Level 2" workshop picks up where Level 1 stopped. In Level 1, attendees took one flaw from a scan to a draft fix. Level 2 hands Claude a bigger project with four parts: putting a threat model to work, burning down a realistic scanner backlog, fixing findings with tests and pull requests, and hunting down every other place the same flaw lives. Anthropic sums up the shift with the line "Run security with Claude, not just a scan."